**I've uploaded a bunch of PDFs to Claude through the Files API from my TypeScript app. What can I actually do with them afterwards, apart from sending them in messages?**

The Anthropic TypeScript SDK gives you four management methods for the Claude Files API, all on `client.files`:

- `list()` enumerates your files.
- `retrieveMetadata(fileId)` reads the metadata of one file, such as its name and size.
- `delete(fileId)` removes a file.
- `download(fileId)` fetches a file's content.

Here `fileId` is the ID string that came back as `id` when the file was uploaded. These methods need SDK 0.119.0 or later and no beta header. The Files API is not available on Amazon Bedrock or Google Vertex AI.